**Auditing and rolling back agent memory**

Rolling back a memory in a Claude Managed Agents memory store is a manual step, because the API has no endpoint for restoring: the developer re-writes the earlier `content`. Concurrent writers can use a `content_sha256` precondition, which provides optimistic concurrency. The audit trail comes from an unchangeable record produced by each write, held for 30 days, with the recent ones always preserved. Developers can list these records, retrieve them or redact them. Each is called a memory version and has an ID starting `memver_…`.